The customer-inquiry-intake skill in Claude for Manufacturing states that "A multi-attachment RFQ is one inquiry with several line items, never several inquiries." An RFQ is a request for quotation. The skill's reasoning is that splitting the package into separate inquiries loses the fact that the customer is asking for the parts together, and it describes that fact as often being the whole commercial point.